# Questions and Answers: Where MCP Versions and Extensions Are Declared

These answers apply to Model Context Protocol (MCP) revision `2026-07-28`.

**Where does a request state its protocol version?**
Every request declares it in the `_meta` field. Over HTTP, the `MCP-Protocol-Version` header carries the version too.

**How do the two sides learn about optional extensions?**
Each side advertises them in the `extensions` field of its capabilities. That field is a map whose keys are extension identifiers and whose values are per-extension settings objects.

**Can an identifier be a bare word with no prefix?**
No. Extension identifiers MUST follow the `_meta` key naming rules, with a mandatory prefix, as in `io.modelcontextprotocol/ui` and `io.modelcontextprotocol/tasks`.

**What does a client's advertisement look like?**
It sits in `_meta`, inside the client capabilities. This client supports the MCP Apps extension, `io.modelcontextprotocol/ui`:

```json
{
  "_meta": {
    "io.modelcontextprotocol/clientCapabilities": {
      "extensions": {
        "io.modelcontextprotocol/ui": {
          "mimeTypes": ["text/html;profile=mcp-app"]
        }
      }
    }
  }
}
```

**What does a server's advertisement look like?**
It appears in the result of `server/discover`. This server supports the Tasks extension, `io.modelcontextprotocol/tasks`, listed beside its `tools` capability:

```json
{
  "capabilities": {
    "tools": {},
    "extensions": {
      "io.modelcontextprotocol/tasks": {}
    }
  }
}
```

**What differs between the two examples?**
The location and the settings differ. The client's `extensions` map is nested under `io.modelcontextprotocol/clientCapabilities` in `_meta` and passes a `mimeTypes` setting, while the server's map is nested under `capabilities` and holds an empty settings object.